**A teammate's config has `claude-haiku-4-5@20251001` and mine has `claude-haiku-4-5-20251001`. Which of us made the typo?**

Possibly neither: each form is right on a different Google Cloud offering. For models earlier than Claude 4.6, Claude Models on Google Cloud (Google managed) takes the Claude API ID with `@` in place of the hyphen before the snapshot date, which gives `claude-haiku-4-5@20251001`. Claude Models on Google Cloud (Anthropic managed) keeps the Claude API ID unchanged, so `claude-haiku-4-5-20251001` is correct there. If you both target the same offering, one of you needs to change. The split doesn't apply to newer models: Claude 4.6 and later models use their Claude API IDs on both offerings.